# Five beliefs about on-demand compaction that turn out to be wrong

On-demand compaction is a beta feature of the Claude API, enabled by the `compact-2026-09-04` header. A request with `"compaction": {"type": "summarize"}` gets no reply. It returns one `compaction` block, made of a readable summary in `content` and a `signature`.

**"The summary gets appended like any other response."** It is a replacement. The returned assistant message stands in for all the messages the compaction request carried. The block goes back exactly as received, signature included. The API places the summary where the block sits and hands every later message to Claude unchanged.

**"The API clears out the old messages."** That describes threshold compaction, where the block follows the messages it covers and the API discards them. In the on-demand version the block leads the history, and application code removes exactly the summarized messages.

**"Compaction can rescue a conversation that has overflowed."** The history must still fit the model's context window when the request is sent, so compact earlier. The model must also support the feature, which `capabilities.compaction` shows in a Models API response requested with the beta header.

**"A small `max_tokens` just produces a shorter summary."** A call that reaches the limit returns no summary at all. The limit (`maxTokens` in the Java and PHP SDKs, `MaxTokens` in C# and Go) covers the whole call, and any thinking before the summary draws from it. Anthropic's examples allow 16,000 tokens.

**"A conversation can be compacted only once."** Sending `compaction` again on a history that opens with a block is supported. The new block condenses the earlier summary along with everything that followed, and from that point only the newest block is sent.